# Worked example: writing the prompt for a fact-check workflow

With Claude Code dynamic workflows, Claude turns your prompt into a JavaScript script that spawns subagents. The prompt therefore describes the harness you want, meaning the stages, the number of agents, what runs in parallel and what comes back, more than it describes the task. This example comes from the Claude Cookbook and is sent through the Python Agent SDK.

The prompt opens with the trigger and a demand for a fixed shape:

```text
Use a workflow to fact-check the draft investor update at investor_update.md against
the source documents in sources/.
Structure the workflow exactly like this:
```

Four numbered stages follow: EXTRACT, VERIFY, SKEPTIC and REPORT. The two in the middle carry the most detail.

**VERIFY** asks for one agent per claim, in parallel, each returning structured output with one of three verdicts:

| Verdict | When | Evidence required |
|---|---|---|
| `"confirmed"` | A document directly supports the claim | The supporting line |
| `"contradicted"` | A document conflicts with the claim | The conflicting line and the correct figure |
| `"unverifiable"` | No document covers the claim | None exists |

Verifiers must quote the exact lines they relied on.

**SKEPTIC** assigns one agent to every `"confirmed"` verdict. That agent re-reads the cited document and tries to refute the confirmation. When the citation turns out not to support the claim, the verdict flips to `"contradicted"`.

The prompt ends with a rule about paths. The SDK's `cwd` option has already set the working directory, so the prompt says so:

```text
The working directory is already set to the folder containing these files. Refer to
every file by relative path (e.g. investor_update.md, sources/monthly_sales.csv) in
the script and in agent prompts; do not embed absolute paths.
```